Some applications on the Claude API leave the planning to the model. Rather than scripting step one, step two and step three, the developer states what should be accomplished and supplies tools that Claude may call. Claude then plans which tools to use and how to put them together to reach that outcome. An application arranged this way, with an objective and tools in place of a fixed sequence, is an agent.